**When a tool's description changes mid-conversation**

Suppose a connector reconnects and lists its tools differently, or one tool keeps its name but gets new descriptive text. On Claude models with preserved thinking, such as Opus 5.5 and later, the tool set is part of the record each thinking block is checked against, so an append-only way to send the change is desirable. The `mid-conversation-tool-changes-2026-07-01` beta on the Claude API offers no natural one for these cases. Its announcement mechanism points at a tool by reference and cannot carry a revised definition under an unchanged name. That mechanism is `tool_addition`.